Which environment variables affect OpenTelemetry tracing in a Claude Platform SDK, and which options does the SDK accept for it? Both answers sit beside the per-language install commands and the instructions for setting up a tracer provider. All four topics belong to SDK tracing, and Claude Platform documents them together at `https://platform.claude.com/docs/en/manage-claude/opentelemetry/sdk.md`.